Replacing the tunnel's own tokens doesn't finish the job after an MCP tunnel compromise in Claude Enterprise, because the servers behind the tunnel are affected too. If the tunnel routed to two MCP servers and an authorization server, the OAuth tokens and secrets issued by all three need rotating. Activity that you don't recognize should be looked for in the saved stack logs and in the MCP servers' logs. These are the **Rotate OAuth tokens and secrets** and **Review the logs** steps.